A Swahili teacher on the Pro plan speaks most of her prompts into the Claude app and would like her everyday use to help the speech recognition get better. She can do that by sharing her recordings. Dictation in Claude for iOS and Android converts speech into a text prompt, with languages other than English in beta, and by default Anthropic deletes the audio once that conversion is done. On the Free, Pro, Max, and Ultra plans, a user can choose to share dictation recordings with Anthropic to help improve both dictation and voice mode, the separate feature for full spoken conversations. Sharing is her decision; if she doesn't opt in, the default deletion applies. The Claude Help Center article "Share your voice recordings with Anthropic" has more about this option.